**Q:** We'd like our own internal dashboard of per-customer usage instead of opening the Claude Console. Our app already has a client assertion and an operator service account token. Is that enough?

**A:** You need one more thing. In Claude Platform OAuth linked billing, which is in beta, reading linked customers' usage from your back end calls for an Admin API credential. The two credentials you already hold are for other tasks. The operator service account's Workload Identity Federation token checks a customer's link status and works with the unlink endpoint. The client assertion authenticates your app when it unlinks a customer through `auth.claude.com`. For the usage dashboard, provision the Admin API credential.